The List Workspaces For Service Account endpoint in the Claude API (`GET /v1/organizations/service_accounts/{service_account_id}/workspaces`) returns an object with two fields. `data` is an array of `ServiceAccountWorkspaceMember` objects, which describe the service account's workspace memberships. `next_page` is either a string or null: the string is an opaque cursor for the next page, and null means that there are no more results.